Up to 24 hours can pass between finishing an import from another AI provider and seeing the updated memory in Claude. That timing applies to the legacy memory experience, the older version that remains in a small number of Team and Enterprise organizations. In the new memory experience, updated memory shows up shortly after the import completes. In both versions the import feature is experimental, and some imported memories may not be incorporated.